**What type does `stream.Current()` give me for Managed Agents events?**

*I've written plenty of Go, but I can't tell how to separate agent messages from status changes on a Claude Managed Agents session stream. Is there a typed way?*

Yes. In the Go SDK's beta sessions API, every item is an `anthropic.BetaManagedAgentsStreamSessionEventsUnion`, a single type that can hold any of the event kinds. Call `AsAny()` on it and use a type switch to reach the concrete event:

```go
current := stream.Current()
switch event := current.AsAny().(type) {
case anthropic.BetaManagedAgentsAgentMessageEvent:
    for _, block := range event.Content {
        fmt.Print(block.Text)
    }
case anthropic.BetaManagedAgentsAgentToolUseEvent:
    fmt.Println(event.Name)
case anthropic.BetaManagedAgentsSessionStatusIdleEvent:
    fmt.Println(event.StopReason.Type)
case anthropic.BetaManagedAgentsSessionErrorEvent:
    fmt.Println(event.Error.Message)
case anthropic.BetaManagedAgentsSessionStatusTerminatedEvent:
    fmt.Println("terminated")
}
```

These five cover agent text, tool use, an idle session, a session error and termination. Inside each case, `event` has that case's concrete type and its fields.